Porting a cache-hit check from one Claude SDK language to another means changing how the cached-token count is reached, because the accessor follows each language's naming. In Java, the number of tokens served from Claude's prompt cache comes from `.usage().cacheReadInputTokens()`. A Go or C# program reads `resp.Usage.CacheReadInputTokens`, and PHP code reads `$message->usage->cacheReadInputTokens`. Four languages share a single form: Python, TypeScript, Ruby and Rust all use `response.usage.cache_read_input_tokens`.